**Describing each file in a skill**

A build engineer named Olu generates the catalog for his firm's Model Context Protocol (MCP) server. His script records each instruction file's path, an MD5 hash and a character count, and he wants to know whether that is enough.

It is not, according to SEP-2640, the MCP Skills Extension proposal (created 2026-04-23). A skill is a directory with a `SKILL.md` and any supporting files. In a `skills/list` entry, every item of the `resources` array needs three fields: `uri`, the file's resource URI; `digest`, the file's SHA-256 digest, shown with a `sha256:` prefix; and `size`, the length in bytes of the file's raw content.

```json
{
  "uri": "skill://pdf-processing/scripts/extract.py",
  "digest": "sha256:f7a8b9c0...",
  "size": 4096
}
```

The digest above is shortened. Olu switches to URIs, SHA-256 and byte counts. The proposal is Final and historical, so later protocol changes appear only in the current specification and its changelog.